Joining or starting a Zoom meeting comes last for an Electron app built on the Meeting SDK, and it happens only once the auth callback has reported success. To reach that point, the app first initializes the SDK, next passes the SDK JWT (JSON Web Token) to the auth module, and then waits on the callback. This four-step order is the client side of the authentication pattern in the partner-built Zoom plugin from Anthropic's knowledge-work-plugins repository.